**Picking a tool for in-page work**

An agent whose assignment lives within a webpage has a tool meant for that setting when it runs on Claude Sonnet 5. That tool is browser use, identified as `browser_toolset_20260801`. The date suffix matches the one on the computer use toolset, `computer_toolset_20260801`, so check the prefix: the name that begins with `browser_` is the one for tasks inside webpages.